**Is there an official course on using Claude Code for longer jobs? I can get it to do quick edits, but I don't know how to leave it alone and trust what comes back.**

Yes. Claude Academy offers a course called Claude Code in Action, at academy.claude.com/courses/claude-code-in-action. Its subject is running long Claude Code sessions without constant supervision and being able to rely on the output. The material is built around four activities: steering the work, configuring Claude, automating repeat tasks, and verifying the results. Along the way it covers scoping long sessions, writing instructions that Claude follows, enforcing rules that must never be skipped, and handing jobs off to unattended or scheduled runs.